**Claude Sonnet 5.5 cut off at the limit. How do I make it keep going?**

*Long report, stop reason came back as `max_tokens`. What do I send next?*

Send a new user turn that asks for the rest, for example "Continue exactly where you left off." In the `messages` list of a Claude API request made with the Anthropic Python SDK, that turn looks like this:

```python
{"role": "user", "content": "Continue exactly where you left off."}
```

The same approach applies to all the current models: Claude Opus 5.5, Claude Sonnet 5.5, Claude Fable 5.1 and Claude Haiku 5.5. Avoid ending the request with the partial reply as an assistant message. That method, known as assistant prefill, gets a 400 error on each of these models and is accepted only on the legacy Claude Haiku 4.5.